**How can I check from a terminal whether my MCP server will pass the browser's CORS preflight for the Claude Office add-ins?**

Send the preflight (the browser's `OPTIONS` request) yourself with `curl`, using the origin that Claude for M365 sends connector requests from, `https://pivot.claude.ai`:

```bash
curl -si -X OPTIONS https://mcp.example.com/mcp -H "Origin: https://pivot.claude.ai" -H "Access-Control-Request-Method: POST" -H "Access-Control-Request-Headers: content-type,mcp-protocol-version"
```

Replace the URL with your server's address. The command asks for `content-type` and `mcp-protocol-version`, the two headers that the add-in sends to every server. Extend `Access-Control-Request-Headers` with any others that apply: `mcp-session-id` if the server returns session IDs, `authorization` if users sign in with OAuth or you set it in `headers`, and each name in the server entry's `headers`.